Chunking in Retrieval Augmented Generation (RAG), where documents are split into smaller pieces and only relevant pieces go to Claude, brings its own requirements. A preprocessing step is needed to split the documents. A search mechanism is needed to find the chunks that are relevant to a question. Text can also be chunked in many ways, so the developer must decide which approach is best.